**What Claude's Research feature delivers**

Research in the Claude apps produces thorough answers in minutes. Each answer comes complete with citations that are easy to check, so a user can verify Claude's findings and trust them. The feature gets there by running multiple searches that build on each other. It is available on the paid plans (Pro, Max, Team, and Enterprise) in Claude on the web, Claude Desktop, and Claude Mobile, and web search has to be turned on.